Audit logs, SCIM, and custom data retention controls are three of the security features that the Claude Enterprise plan adds on top of the Team plan. Audit logs capture key information about user actions, system events, and data access. SCIM stands for System for Cross-domain Identity Management. All three belong to the set of Enterprise features meant to ensure the safety and compliance of an organization's data.